**The `"mcp[cli]<2"` requirement**

`"mcp[cli]<2"` is the requirement that installs version 1 of the Model Context Protocol (MCP) Python SDK. The Claude Academy lesson "Defining tools with MCP" is written for that version and builds its server with the `FastMCP` class. The lesson's project setup installs version 1 automatically, but anyone setting up their own project to follow the FastMCP code should install this requirement:

```
"mcp[cli]<2"
```

On version 2, the lesson's `FastMCP` import fails because the class was renamed to `MCPServer`.